# The Publishing setting for plugins and skills in Claude organizations

Members of a Claude Team or Enterprise organization can offer a plugin they made to the organization's library by selecting **Publish to org** on the plugin's page. One setting, **Publishing**, decides whether members can do this and whether each request waits for review. It sits under **Policy** in **Organization settings**, and it covers skills as well as plugins.

Owners and Primary Owners can change the setting. On Enterprise, so can a member whose custom role includes managing the organization's libraries.

## The three values

**Requires review** puts a reviewer between the author and everyone else. A member submits the plugin, and no other member gets it until a reviewer approves the request.

**Open** removes the review step, so members publish on their own. Where the organization scans what members publish, the plugin goes live after the security scan passes.

**Off** stops member publishing. Members don't see **Publish to org**. Requests that were already waiting are hidden, and they stay hidden until publishing is turned back on.

## What applies when nobody has chosen

An organization in which nobody has picked a **Publishing** value runs on its plan's default:

| Plan | Default |
| :- | :- |
| Team | **Open** |
| Enterprise | **Requires review**, or **Open** for some organizations |

A Team Owner who wants to approve each plugin before it reaches other members therefore has to select **Requires review** deliberately. An Enterprise Owner can't tell the default from the plan alone, because some Enterprise organizations default to **Open**, and should look at **Policy** or choose a value there.